A print shop owner has just bought a large new machine and assumes the bill goes in with paper and ink as an ordinary cost. The ap-processor skill in Anthropic's small-business plugin lists this among the categories that routinely go wrong. Its coding rules say equipment over the owner's capitalization threshold, the price above which a purchase is treated as an asset, is coded as a fixed asset and not as an expense. The reason given is that the choice changes the P&L (the profit and loss statement) and the tax return. The threshold belongs to the owner, so Claude is told to ask for it once and remember it. The plugin does not provide tax advice, and the owner should review the result.